Asked to gather background material so an assistant could learn how his company judges launch risk, a paralegal named Luis reached first for the product managers' feature write-ups, which were easy to find. The assistant was the Product Counsel Plugin (product-legal) from Anthropic's claude-for-legal repository, and those write-ups were PRDs, or product requirements documents.

They are the wrong input for this step. The plugin's cold-start-interview skill tells Claude, "Don't read PRDs instead of review docs." Its reasoning is that the PRD tells what the feature does, while the review doc tells what the lawyer worried about, and the skill wants the second one. Risk calibration is built from what actually blocked versus what shipped.

Luis should instead pull past launch review docs. The skill asks for 10 of them, from the launch tracker or Drive, and has Claude read them all.